A retail analytics dashboard lets shop owners ask questions about their sales charts. The developer runs Claude Opus 5.5 at `low` effort and attached a stronger model through the advisor tool (beta) as a safety net, assuming that its presence alone protects quality.

An advisor contributes only when the executor, the model running the loop, actually consults it. In Anthropic's measurements, pairings whose executor rarely or never consulted scored within run-to-run noise of the executor alone, or lower.

The Chartography benchmark shows the bad case. Claude Opus 5.5 at `low` consulted its Claude Fable 5.1 advisor on 1 of 300 tasks. The pairing scored 61.7, which was 7 points below the executor alone and beyond run-to-run noise, at about the same cost. The developer should count consultations on real questions and compare scores with the advisor removed.